Two properties of one MCP (Model Context Protocol) tool cannot claim the same custom header name, and changing the capitalization does not make the names different. If both properties use `"Region"`, or one uses `"Region"` and the other `"REGION"`, the client is required to reject the tool definition. This case-insensitive uniqueness rule governs `x-mcp-header`, the schema annotation that exposes a tool parameter as an `Mcp-Param-{Name}` header on the Streamable HTTP transport. It comes from SEP-2243 (created 2026-02-04), a Final proposal that does not reflect later changes to the protocol.